**Q: Before we build long-lived tooling on Enterprise Admin API keys, which of the scopes depend on beta features?**

Four groups of scopes cover APIs that are in beta:

* Admin API project tags: `read:project_tags`, `write:project_tags`
* Admin API IP allowlist: `read:ip_allowlist`, `write:ip_allowlist`
* Connectors API: `read:connectors`, `write:connector_requests`
* Claude Code Managed Settings API: `read:claude_code_managed_settings`, `write:claude_code_managed_settings`

Two individual capabilities inside other scopes are also in beta. One is signing members out everywhere, which is part of `write:members` in Admin API user management. The other is reading user preferences, which is part of the Compliance API scope `read:compliance_user_data`. Note too that `read:compliance_org_data` reaches the Connectors API `GET` endpoints, and those are in beta because the Connectors API is.